# Timeline of a Step 4 Run in the Clinical Trial Protocol Skill

Step 4 of the clinical-trial-protocol skill, part of Anthropic's anthropics/healthcare repository, generates protocol Sections 8-11. The stages below show what the skill tells Claude to do and which of the six required files each stage relies on.

**Stage 1: Verify Step 3.** Claude reads `waypoints/02_protocol_metadata.json` and looks for a `step_3_status` of "completed". It also checks that `waypoints/02_protocol_foundation.md` (Sections 1-5, produced in Step 2) and `waypoints/03_protocol_intervention.md` (Sections 6-7, produced in Step 3) exist. An incomplete Step 3 ends the run here: Claude shows an error that asks the user to finish Step 3 and its intervention details first, then exits.

**Stage 2: Calculate sample size.** This stage uses `scripts/sample_size_calculator.py`. One exception applies. The calculator may not support time-to-event endpoints such as survival, so when the primary endpoint is of that type Claude draws on patterns from similar trials and attaches a disclaimer.

**Stage 3: Read the template and guidance.** Claude reads the protocol template from the metadata, together with shared guidance. The file `waypoints/intervention_metadata.json` must hold the `protocol_template` field that comes from Step 2.

**Stage 4: Synthesize content.** Claude composes the operational and statistical material for Sections 8-11.

**Stage 5: Write the output files.** The new sections are saved, and all protocol sections are concatenated into a single draft.

**Stage 6: Update metadata.** The run closes with updates to both the protocol metadata and the intervention metadata.

The sixth required file, `waypoints/01_clinical_research_summary.json`, is also listed among the prerequisites for Step 4.